**We're swapping `AnthropicFullAccess` for a tighter hand-written policy on Claude Platform on AWS. Is copying over the `aws-external-anthropic` actions enough?**

No, you would lose two AWS STS permissions. The Claude Platform on AWS gateway calls STS as your principal to obtain a JWT for Anthropic, which takes `sts:GetWebIdentityToken` and `sts:TagGetWebIdentityToken`. `AnthropicFullAccess`, `AnthropicLimitedAccess`, `AnthropicReadOnlyAccess` and administrator access include both. A custom policy has to grant them explicitly. Omit either one and requests, whether by SigV4 or API key, return a 403 `permission_error` naming the denied action, despite your `aws-external-anthropic` grants.

Add these to the `Statement` array:

```json
{
  "Effect": "Allow",
  "Action": "sts:TagGetWebIdentityToken",
  "Resource": "*"
},
{
  "Effect": "Allow",
  "Action": "sts:GetWebIdentityToken",
  "Resource": "*",
  "Condition": {
    "ForAnyValue:StringEquals": {
      "sts:IdentityTokenAudience": [
        "https://api.anthropic.com",
        "https://platform.claude.com"
      ]
    },
    "StringEquals": {
      "aws:CalledViaLast": "aws-external-anthropic.amazonaws.com"
    }
  }
}
```

The condition allows the token only for gateway calls that name an Anthropic audience.